**Will a thinking summary keep chat users occupied?**

*My product manager wants to promise that our support chat "always shows Claude reasoning live" once we pick the summary option. Can we make that promise?*

Not without testing your model. The readable summary, selected through the `display` field on the Claude API's thinking configuration, is the option intended for chat interfaces, so the choice is sensible. Its timing varies, though. On some models the summary is delivered only when thinking has ended, and then it covers none of the silent wait.

Stream a few real requests on the exact model you use and record when the first visible content lands. Track time to first text and time to finish too, because a display setting can delay the answer itself.